**Q: My company seems to be blocking me from adding a connector with `claude mcp add --web`. Who do I ask, and for what?**

That depends on which message Claude Code stopped with:

- `Your organization manages this computer's MCP servers`: ask your administrator to add the server to the managed configuration.
- `Your MCP settings or your organization's policy don't allow`: check `deniedMcpServers` and `allowedMcpServers`, or ask your administrator. As the wording says, the block can come from your own MCP settings as well as from policy.
- `turned off by your organization's connector settings`: ask an Owner for access to the connector.

The first two lead to your administrator or your settings, while the third leads to an Owner of your claude.ai organization.